Before approving a teammate's plan, an engineering lead at a logistics firm wants to know which pieces a request passes through on its way to Zoom. The plan follows "S2S OAuth with Redis Caching (Production Pattern)", the Server-to-Server OAuth example in the partner-built Zoom plugin in Anthropic's knowledge-work-plugins repository.

Its architecture has four layers, in this order. First comes the Express app, which receives the request. Second is the `tokenCheck` middleware, which manages tokens automatically. Third is the Redis cache, where expiration is based on a TTL, the time to live after which Redis drops a key. Last are the protected Zoom API routes.

Because the middleware and the cache come before the routes, a route handler needs no refresh logic of its own. The middleware checks Redis, requests a token from Zoom if none is cached, and attaches the token to the request.